MDM or managed settings files are the delivery mechanism to use for the Claude Code `availableModels` allowlist when sessions run on a third-party provider. Such providers include Amazon Bedrock, Google Cloud's Agent Platform, Microsoft Foundry, and Claude Platform on AWS. The allowlist restricts which models users can select, and Claude Code enforces it on the surfaces that receive it. This example permits the Sonnet and Haiku families:

```json
{
  "availableModels": ["sonnet", "haiku"]
}
```